On race morning, a marathon organizer's volunteer wants a small script that answers questions about today's conditions and prints the reply as it is written. His first attempt knew nothing about the current day.

The web search tool in the Claude Messages API fits, combined with streaming in the Python SDK. The tool goes in the `tools` list, and `client.messages.stream` opens the stream:

```python
client = anthropic.Anthropic()

with client.messages.stream(
    model="claude-opus-5-6",
    max_tokens=1024,
    tools=[{"type": "web_search_20250305", "name": "web_search", "max_uses": 5}],
    messages=[
        {"role": "user", "content": "What is the weather like in Chicago today?"}
    ],
) as stream:
    for text in stream.text_stream:
        print(text, end="", flush=True)
```

The `with` block yields `stream`, and looping over `stream.text_stream` hands back pieces of text as they arrive. Passing `end=""` keeps the pieces joined, while `flush=True` shows each one immediately. The tool entry needs its type `web_search_20250305` spelled exactly.